**`outputFormat` (TypeScript) and `output_format` (Python)**

`outputFormat` in TypeScript and `output_format` in Python are two spellings of the same Claude Agent SDK option, the one that requests a structured output: validated JSON in a shape the developer defines. Its value is an object with two keys. `type` is set to `"json_schema"`, and `schema` holds a JSON Schema object that defines the structure of the output.

```typescript
const options = {
  outputFormat: {
    type: "json_schema",
    schema: {
      type: "object",
      properties: { company_name: { type: "string" } },
      required: ["company_name"]
    }
  }
};
```

In Python, the same object goes in `ClaudeAgentOptions(output_format={"type": "json_schema", "schema": schema})`.